**Decision guide: which call the launch-review skill may issue, and when**

This guide covers the verdict in a memo produced by the launch-review skill, part of the product-legal plugin in Anthropic's claude-for-legal repository on GitHub. In the skill's default template, the memo opens with a "Bottom line": one paragraph saying whether the feature can ship and what must happen first. One of four calls comes after it: Clear to ship, Ship with conditions, Blocked pending X, or Needs escalation.

**Is the call "Blocked pending X" or "Needs escalation"?** No gate applies. The skill treats these two as review calls rather than clearances.

**Is the call "Clear to ship" or "Ship with conditions"?** Before issuing it, Claude is to read `## Who's using this` in `~/.claude/plugins/config/claude-for-legal/product-legal/CLAUDE.md` and check the user's role.

**Is the role Non-lawyer?** Claude asks whether the user has reviewed the launch with an attorney. Neither clearance may be issued without an explicit yes.

**Was the answer no?** Claude writes a 1-page brief for the user to take to an attorney. It sets out the launch, the findings by category, any open questions, the residual risk that remains after conditions, and the three things to ask the attorney before the launch goes out.

**Does the user still need to find a lawyer?** The skill points to the professional regulator's referral service as the fastest place to start. In the US that means the state bar. In England & Wales it is the SRA or the Bar Standards Board. In Scotland, Northern Ireland, Ireland, Canada or Australia it is the Law Society, and elsewhere it is the jurisdiction's equivalent body.